A successfully created session proves nothing about whether an agent's Model Context Protocol (MCP) servers are reachable or accept their credentials, because Claude Managed Agents (beta) validates neither at that point. Two MCP-related conditions do stop the request. One is a declared server whose host is not allowed under `limited` networking, which produces a 400 error. The other is an organization that has switched off the MCP connector. Both are enforced during session creation.